Checking that a desktop driver clicks where it should requires no API request. With the Anthropic Python SDK's beta computer toolset, you write the tool call yourself, setting `toolset_name="computer"`, the tool's `name` and its `input`, and give it to `tool_result()` on the driver instance, called `desktop` here:

```py
use = BetaToolUseBlock(type="tool_use", id="toolu_1", toolset_name="computer", name="left_click", input={"coordinate": [640, 360]})
result = desktop.tool_result(use)
```

The class for that hand-made call is `BetaToolUseBlock`, imported from `anthropic.types.beta`.